**Q: Before we commit to an architecture: where do memory stores *not* work with self-hosted Claude Managed Agents sandboxes?**

There are two kinds of exclusion. By platform, memory stores in self-hosted sandboxes aren't available on Claude Platform on AWS or on Claude Models on Google Cloud (Anthropic managed), whichever worker you run.

By worker, stores are not mounted by the `ant` CLI worker, nor by the C#, Java, PHP, Ruby or Rust SDKs. The worker is the process on your side that claims work from Anthropic's queue and executes the agent's tools, and in a self-hosted environment it is also what downloads and syncs the store. That leaves the Python, TypeScript and Go SDK workers (`EnvironmentWorker`) as the ones that support memory stores.